Before letting a teammate leave an agent running unattended on a workstation, a systems administrator named Farid asks what keeps it from touching files elsewhere on the machine or running arbitrary commands.

The agent comes from the Autonomous Coding Agent Demo in Anthropic's claude-quickstarts repository. The demo uses a defense-in-depth security approach, meaning several protective layers rather than one, implemented in `security.py` and `client.py`. There are three layers:

1. An OS-level sandbox, in which bash commands run in an isolated environment.
2. Filesystem restrictions, which limit file operations to the project directory only.
3. A bash allowlist, which permits only specific commands.

Any command not in the allowlist is blocked by the security hook. Farid can review the setup by reading `security.py`, which holds the allowlist and its validation, and `client.py`, which holds the Claude SDK client configuration.